**`channel.settings.instructions` in Python**

`channel.settings.instructions` holds the instruction text of a Slack channel object from the Claude Tag API, a beta for Claude Enterprise organizations only. Retrieve the channel by its `slch_` ID with `include_inherited=True`, and the field contains the instructions that apply in the channel. `ANTHROPIC_API_KEY` must hold the Enterprise Admin API key.

```python
import anthropic

client = anthropic.Anthropic()

channel = client.beta.organization.claude_tag.slack_channels.retrieve(
    "slch_011CZkZmRt4vNq8sHbYw2KdX",
    include_inherited=True,
)

print(channel.settings.instructions)
```